**What an admin's survey export contains and how it is logged**

A blank email address in a CSV of survey responses means the address is no longer available, as happens when the member has left the organization. Every response gets its own row, which also lists the answers, the time of submission, the product the member answered in, and the groups, department and cost center through which they were invited. When an organization admin downloads this file, Anthropic's Compliance API feed (`GET /v1/compliance/activities`) logs it as `claude_survey_responses_exported`.